The `<source>` subtag names a file inside a multidocument Claude prompt, while its companion `<document_content>` holds that file's text. Both live within a `<document>` element, one element per file, and additional subtags can carry any other metadata. For current Claude models, including Claude 4.6 and later models and Claude Haiku 4.5, this structure adds clarity by keeping content apart from metadata. Here `{{ANNUAL_REPORT}}` is a placeholder for the report's text:

```xml
<document index="1">
  <source>annual_report_2023.pdf</source>
  <document_content>
    {{ANNUAL_REPORT}}
  </document_content>
</document>
```